Argo CD and `kubectl apply` installs of a Claude Enterprise MCP tunnel, Kustomize included, borrow from the Helm instructions during a token leak response. Wherever a step gives instructions for the tool actually in use, those apply. Wherever it gives none, the engineer follows the Helm version of the step. Those Helm commands assume `values.yaml` and the name `mcp-tunnel` unless a step says otherwise or the install has another name.